**If I only want to see my Realize campaigns and the creatives under them, that's the campaigns piece of the Realize Plugin, correct?**

Correct. The campaigns component of the Realize Plugin, found in the Claude plugin marketplace, lists and inspects Realize campaigns along with their creatives/items. One condition applies: it is meant to be used after an `account_id` has been resolved. That identifier comes from the plugin's accounts component, which discovers Realize accounts and must run before any campaign query. Creating or updating campaigns is described under a different component, manage-campaigns, while campaigns handles the listing and inspecting.